A free scheduler with paid plans alongside it is how one social media plugin in the Claude marketplace describes its pricing. Its listing calls those paid plans "low-cost". The product described this way is JuzPost, and the plugin that lets users schedule and publish posts with it from Claude is titled JuzPost - Social Media Scheduler.